A model that is told about a time limit can plan its work around it. In programmatic tool calling on the Claude API, where sandboxed code calls the request's other tools, each Python cell gets 90 seconds of wall-clock time. One code execution version mentions this limit in its tool description so that Claude can budget long-running cells, and that version is `code_execution_20260521`. It shares its runtime with `code_execution_20260120`. Programmatic tool calling is absent on Claude Haiku 4.5.